**Why `--since` is left off when checking MCP tunnel capacity**

`--since` should be omitted when you read a tunnel client's log to test whether a Claude Enterprise MCP tunnel is at capacity. The confirming line, `relay reports this tunnel at capacity`, is written only in roughly the first minute of the wait. A client refused at the limit otherwise waits and keeps repeating `relay authenticated`. On Helm, ignore an older capacity line from a pod whose `READY` column shows `2/2`, since it needs no action.